**PostCompact matcher values**

A PostCompact hook in Claude Code runs after a conversation has been compacted, and its matcher takes the same two values that PreCompact accepts. The value `manual` fires after the user runs `/compact`. The value `auto` covers two situations: an auto-compact that happens when the conversation reaches the auto-compact window, and idle compaction.